AgentPhone's Claude marketplace listing draws a conclusion from the product's two-way design, in which agents read text threads and handle live calls and then respond in context. The listing says this makes voice and messaging "a first-class communication and identity channel for agents". In practical terms, it says, agents using AgentPhone can reach customers, coordinate with people and run calls end to end.